**Adding a new memory to a memory store on Amazon Bedrock**

To put a new memory into a memory store, a client sends a POST request to the path of that store's memories, with the store's ID in place of `{memory_store_id}`.

```
POST /anthropic/v1/memory_stores/{memory_store_id}/memories
```

The Claude platform docs list this request in the Memories (Amazon Bedrock) beta API reference, where the operation is called Create a Memory.